**SSH session, Claude Desktop Code tab. Instructions opens but won't let me type. Broken?**

It isn't broken; it's view-only. In SSH and WSL sessions in Claude Desktop's Code tab, you can view both **Instructions** and **Memory** as long as the **Environment** card in the session details panel (the cards beside the chat) shows them. Editing them directly isn't always possible in those session types, though. When either one turns out to be view-only, ask Claude in the chat to make the change for you. The same advice holds whether you're connected over SSH or working in WSL.